**Q: Where does the FDA protocol template in anthropics/healthcare deal with telling participants their scan or lab results? And does rescue medication come up there?**

Both appear in Section 8.1 (Efficacy Assessments) of the template used by the clinical-trial-protocol skill. Authors are told to include a discussion of the results of any study-specific procedures that will be provided to the participant, and the examples given are radiographic or other imaging and laboratory evaluations. On rescue medication, meaning medication that may be provided during the study as "rescue therapy", 8.1 asks the protocol to address when endpoints will be assessed with respect to its dosing. That instruction holds only if it is applicable to the trial.